# Support ticket: "My server name is refused, but a wrong tool name is not"

**Customer report.** We call a remote MCP (Model Context Protocol) server through the MCP connector, the beta feature of the Claude Messages API. The server has a public `https://` URL, but its `name` is still `localhost:8080` from early development. On Claude Sonnet 5.6 we get a 400 with `mcp_server_name_invalid`. Meanwhile our toolset's `configs` lists a tool that the server removed, and the API never complained. Which names are checked?

**Reply.** Server names and tool names follow different rules.

On Claude Opus 5.6 and Claude Sonnet 5.6, the API inspects server names and refuses one that is empty, too long, or contains an unsupported character. Your colon is such a character. The error message states the limits. The check also covers the names inside `mcp_tool_use` blocks, the records of Claude's MCP tool calls, when you send them back.

Pick a short name made of ASCII letters, digits, hyphens and underscores, such as `example-mcp`. Change it in the server entry and in the toolset:

```json
{"type": "mcp_toolset", "mcp_server_name": "example-mcp"}
```

Both edits are needed. A toolset's `mcp_server_name` has to match a server defined in `mcp_servers`, and every defined server has to be referenced by exactly one toolset. If you rename only one side, the toolset points at nothing and the server has no toolset.

For conversations that are already running under the old name, follow the renaming steps in the Claude Sonnet 5.6 migration guide. The Claude Opus 5.6 migration guide covers the same task for that model.

The leftover `configs` key is allowed by design. Since a server's tools can change, the API accepts tool names there that the server does not offer.